# Worked example: reading four verdicts from a Claude RAG evaluation

The July 2, 2024 Claude Cookbook guide on retrieval augmented generation (RAG, answering from retrieved documents) scores its pipeline on 100 questions about the Claude documentation. For every question a judge model, Claude 3.5 Sonnet in the recorded run, sets the pipeline's Generated Answer beside a reference Correct Answer. It replies inside `<content>` tags with an `<explanation>` and an `<is_correct>` value of true or false.

**Claude for Sheets: true.** The reference said to get started by copying the template workbook that Anthropic provides. The Generated Answer said so too and added next steps, which contradicted nothing.

**Images: true.** Both answers agreed that images go to Claude base64-encoded within the message content, and that JPEG, PNG, GIF and WebP are the supported formats. One said "image content block" and the other described a content field with type set to image. The judge called that a minor variation in wording.

**Latency: true.** Time to first token (TTFT) is the time to generate a response's first token, a single component of overall latency. The Generated Answer kept that relationship and elaborated on it.

**Benefits of prompting: false.** The Generated Answer listed resource efficiency and speed. The judge found nothing wrong in those claims, but the reference's key point, domain adaptation, was absent.

Across the four, Claude 3.5 Sonnet tolerated rewording and extra material as long as the substance matched and nothing conflicted. It did not accept an answer that left out the critical point.